# One Endpoint, Three Addresses: List Workspace Rate Limits Across Platforms

The Claude API's List Workspace Rate Limits endpoint, `GET /v1/organizations/workspaces/{workspace_id}/rate_limits`, reports the rate limits of a single workspace. By default it returns only the groups and limiter types that have a workspace-level override, meaning a value stored on the workspace in place of the organization's value. Besides `api.anthropic.com`, the endpoint is reachable on Claude Platform on AWS and on Google Cloud (Anthropic managed). Each of those platforms has its own base URL and its own way of authenticating.

The three addresses end identically and differ in what comes before the path:

```text
Claude API, direct:
https://api.anthropic.com/v1/organizations/workspaces/$WORKSPACE_ID/rate_limits

Claude Platform on AWS:
https://aws-external-anthropic.$AWS_REGION.api.aws/v1/organizations/workspaces/$WORKSPACE_ID/rate_limits

Google Cloud (Anthropic managed):
https://claude.googleapis.com/v1/projects/$ANTHROPIC_GOOGLE_CLOUD_PROJECT/locations/global/claudeOrganization/invoke/v1/organizations/workspaces/$WORKSPACE_ID/rate_limits
```

On AWS, the variable part sits in the hostname. The region appears between `aws-external-anthropic` and `api.aws`, and the Claude API path follows the host with nothing in between.

Google Cloud works the other way around. Its host, `claude.googleapis.com`, contains no variable, and a prefix in the path carries the Google Cloud project and the location `global`. The Claude API path begins only after `claudeOrganization/invoke`. As a result, `/v1/` occurs twice in the Google Cloud URL: once before `projects` and once before `organizations`.

One header is common to the AWS and Google Cloud requests. Both send `anthropic-version: 2026-10-21`, the same value that the direct request to `api.anthropic.com` uses. The credentials are what change: AWS SigV4 request signing on Claude Platform on AWS, and a Google Cloud access token on Google Cloud.